**When an application gets commentary it did not ask for**

An application that requests a JSON object, a Python script or a bulleted list may receive more than the data: a few sentences of explanation, plus triple-backtick markdown fences around the content. For software that wants only the raw output, those additions get in the way. The cause is Claude's inclination to be helpful and explain its work, which Claude Academy's course on using Claude with Google Cloud's Vertex AI describes as a common issue in structured data generation.